**Two possible sources for each kind of Anthropic request**

A Git host or identity federation service contacted by Anthropic should expect either of two outbound ranges, `160.79.104.0/21` or `153.61.216.0/21`. That pair also applies to connectors, webhooks, inference hooks, encryption key services, Claude Tag's connected services and OpenTelemetry trace deliveries, except that trace deliveries on Claude Platform on AWS use other, changeable addresses. File downloads follow a different pair: `160.79.104.0/21` or `153.61.208.0/21`. Traffic types beyond these exist, so the breakdown is not complete.